Anthropic's additional reporting options give users ways to report content other than the "thumbs down" button that appears on Claude's responses. They are linked from the Claude Help Center article on compliance with Australia's Digital Industry Standard (DIS Standard). The button remains the in-product route: clicking it within Claude begins the reporting process.